When a credential is permanently removed from a vault on Claude's API platform, the Compliance API activity feed notes which credential was removed and which vault held it. The credential appears as an ID like "vcrd_01HX..." in `credential_id`, and its former vault as an ID like "vlt_01HX..." in `vault_id`. A `workspace_id` may also be present. These permanent deletions are listed by `GET /v1/compliance/activities` under the type `platform_vault_credential_deleted`, which differs from the archiving activity `platform_vault_credential_archived`.